**Save and Confirm: attaching a CMEK key to a workspace**

**Save** and **Confirm** are the two buttons that attach a customer-managed encryption key (CMEK) to a Claude Platform workspace, an action that can't be undone. On the Data retention page in the Claude Console, select the workspace from the top dropdown, pick the key under **Encryption key**, and click **Save**. Next, tick the checkbox stating that you have read the CMEK documentation and click **Confirm**. The Console answers with **Workspace settings updated.**